**Is setting external_key_id enough on every platform?**

*Writing Terraform to attach encryption keys to workspaces on all three platforms we use. Same steps everywhere?*

No. After you grant Anthropic access to the key, the Anthropic Terraform provider's steps follow the platform of your provider block:

* **Claude API:** apply the `anthropic_external_key` resource on its own, validate the key, and then set `external_key_id` on the `anthropic_workspace`.
* **Claude Platform on AWS:** declare `anthropic_external_key` and set `external_key_id` on an `anthropic_workspace`. Attaching checks the key.
* **Claude Models on Google Cloud (Anthropic managed):** apply `anthropic_external_key`, and then verify the key and attach it in the Claude Console.

On Google Cloud, then, the last steps happen outside Terraform. An attached key can't be detached or replaced.